**Streaming without handling events**

*Our Rust batch job streams from the Claude API, but nobody watches the output. We just want the finished response. Must we still write a `while let` loop that drains the events and ignores them?*

You can leave the loop out. With the Claude API Rust SDK, a program that needs only the complete message calls `final_message()` directly on the stream:

```rust
let mut stream = client.messages().create_stream(params).accumulate().await?;
let message = stream.final_message().await?;
println!("{} output tokens", message.usage.output_tokens);
```

Keep `accumulate()` before `.await`, since that call is what makes the stream build the final message. This short form suits requests with `max_tokens` above 21,333, which should be streamed because the non-streaming `create()` fails before sending under the default timeout.